`limit` is an optional numeric query parameter of List RBAC Groups (`GET /v1/organizations/rbac_groups`), a beta organization endpoint of the Claude API that only Claude Enterprise organizations can call. It sets how many items come back on each page. Leaving it out gives pages of `20`, and accepted values run from `1` to `1000`. This request asks for 100 groups:

```bash
curl "https://api.anthropic.com/v1/organizations/rbac_groups?limit=100" \
    -H 'anthropic-version: 2026-10-21' \
    -H "Authorization: Bearer $ANTHROPIC_API_KEY"
```